The Claude for Financial Advisors plugin's CAISey rules separate two kinds of later message in a thread with CAISey, CAIS's assistant. One is the reply that names the household when CAISey asks which is meant; the other is the follow-up that asks for fields CAISey left unstated. The reply does not use up the follow-up. Once CAISey has answered, Claude may still ask once more, so such a thread can take three calls: the question, the reply and the follow-up.